`owner`, `membership_admin` and `primary_owner` are the administrative roles of a Claude Enterprise organization. They are assigned in claude.ai organization settings rather than through the Admin API. The API can still read them, so a member list shows who holds each one. It cannot modify or remove a member who holds any of the three.